**Q: Claude Code stopped on `rm -rf "$(pwd)"`. What's the accepted way to delete something when the path comes from another command?**

Split it into two steps. Run the command substitution on its own first, then remove the literal paths it prints. The permission prompt tells Claude to do the same thing.

Claude Code treats a recursive `rm` whose target is only command substitution output as a critical-path removal, the category for protected directories such as your home or working directory, because it can't check the target before the command runs. A literal target is still checked, so if the printed path is itself critical, as your working directory is, that removal is still flagged.